After an update, staff at a manufacturing company report that their turns in the Claude tab fail. The network engineer recalls that his proxy, which sits in front of Amazon Bedrock, rejects requests it doesn't recognize.

That filtering is a likely cause in Claude Desktop on third-party inference (3P). In version 19.39161.1 or later, a Claude tab session in **Manual** mode asks the inference provider to review Claude's shell commands and the sub-agents it starts. If a proxy refuses the requests that ask for this review, turns in the Claude tab can fail. Setting `autoModeEnabled` to `false` doesn't stop the review, and no Claude Desktop setting turns it off. The fix is on the proxy: the engineer configures it to pass each request through to the provider unchanged.